**Q: Reviewing a teammate's pull request. It adds a system-role message after turn five of a Claude Opus 5.5 chat, and it goes through Converse on Amazon Bedrock (bedrock-runtime). Approve?**

Ask for a change first: that request has to go through InvokeModel. On Amazon Bedrock (bedrock-runtime), mid-conversation system messages (entries with `role: "system"` appended to the Messages API `messages` array) are available through InvokeModel only, and Converse does not support them. The model is fine, since Claude Opus 5.5 is supported there. While reviewing, also check placement. A system message with content must directly follow a `user` turn or an `assistant` turn ending in a server tool result, must precede an `assistant` turn or end the array, and can't sit between a `tool_use` block and its `tool_result`. Otherwise the request returns a 400 error.